A university's desktop support lead, Amara, is estimating the workload for a staff rollout. She needs to know whether her technicians must check every office computer before people can log in to Claude with their Microsoft work accounts.

For Claude Desktop on 3P with Microsoft Foundry, the answer depends on which in-app Entra ID sign-in flow she picks with `inferenceFoundryAuthFlow`. The device-code flow (the default) and the `browser` flow both finish in the default web browser, and neither needs per-device preparation.

The `broker` flow is different. It signs in through the operating system's native Microsoft identity broker, so each device must meet the platform requirements of the OS identity broker. If Amara chooses `broker`, she should plan to confirm that every machine meets those requirements. If she chooses either of the other two flows, she can leave device preparation out of her estimate.